**Q: I've integrated a few payroll systems before. Beyond individual workers, what does the Gusto plugin give Claude at the level of the business itself, such as setup and org structure?**

Five tools in the Gusto plugin for Claude concern the company and its onboarding. Three of them are about the company and how it is organized: `create_company`, `get_company` and `get_departments`. The other two are about company onboarding: `get_company_onboarding_status` and `get_company_onboarding_package`. Of these five, `create_company` is the only one whose name doesn't begin with `get_`. They appear in the tool list of the plugin's Claude marketplace listing, together with tools for payroll, time records, employees and contractors.